# Claude Code environment variables: questions from daily use

**My cleanup hook is cut short when I run `/clear`. How long does it get?**
SessionEnd hooks, the hooks tied to the end of a Claude Code session, have a default budget of 1.5 seconds. That budget covers `/clear`, session exit, and switching sessions with the interactive `/resume` command. Claude Code raises it automatically to the highest per-hook `timeout` in your settings files, to a ceiling of 60 seconds.

**The hook comes from a plugin and has a long timeout. Why didn't the budget grow?**
Timeouts on plugin-provided hooks don't raise it. Override the budget with `CLAUDE_CODE_SESSIONEND_HOOKS_TIMEOUT_MS`, given in milliseconds. The number you choose also becomes the timeout of every hook that declares no `timeout`.

```json
{
  "env": {
    "CLAUDE_CODE_SESSIONEND_HOOKS_TIMEOUT_MS": "8000"
  }
}
```

**My logging wrapper records far more than the command Claude ran. Is it broken?**
It is working as designed. A wrapper named in `CLAUDE_CODE_SHELL_PREFIX` receives each wrapped command line in its `$1` argument. On Bash tool calls that argument is the complete shell invocation that Claude Code builds, including the environment setup.

**How can I see invisible characters in output?**
On Claude Code v2.1.326 or later, set `CLAUDE_CODE_SHOW_HIDDEN_CHARACTERS` to `1`. Invisible characters in Claude's replies and in command output then appear as codes such as `<U+200B>`. Setting it to `0` leaves them invisible.

**An old shell profile exports `CLAUDE_CODE_SEND_FEEDBACK`. Should I keep it?**
Take it out. The variable controlled Claude-drafted feedback, and both the feature and the variable were removed on December 7, 2026.